# Questions and answers about deleting content with the Compliance API

The Compliance API lets Claude Enterprise organizations delete claude.ai content with a Compliance Access Key that has the `delete:compliance_user_data` scope.

**What do the chat, file and project delete endpoints cover?**
Four endpoints share this work. Delete chat takes a chat together with its messages and the files attached to them. Delete file accepts chat files as well as project files. Delete project document removes one document by its ID, and Delete project removes a whole project.

**Is there an undo?**
No. Each delete that succeeds is permanent, with no period for recovery. After Delete chat runs, the chat can't be restored and list responses no longer include it.

**Does permanent mean that everything related is gone?**
Not always, because related content can remain. Cloud sessions show the boundary. In the unified Claude experience, a chat can continue in a session in the cloud, and Delete chat also removes the sessions started for that chat. Sessions launched by those sessions are left in place.

**How is a request formed?**
Use the `DELETE` method on the resource's URL with two headers. For a chat, whose ID looks like `claude_chat_...`:

```bash
curl --fail-with-body -sS -X DELETE \
  "https://api.anthropic.com/v1/compliance/apps/chats/$CHAT_ID" \
  -H "x-api-key: $ANTHROPIC_COMPLIANCE_ACCESS_KEY" \
  -H "anthropic-version: 2026-10-21"
```

The URL is the only part that differs for the other three endpoints.

**How does a client know the delete worked?**
Success returns a short envelope made of an `id` and a `type`. For a chat it has the form `{"id": "claude_chat_...", "type": "claude_chat_deleted"}`. Inspect `type` before counting the delete as confirmed.